Clinical-note-extract, a skill in Anthropic's anthropics/healthcare repository, sets a two-part standard for trusting an extracted field. The field must have `span_verified`, meaning its cited passage appears verbatim in the note, and its `check`, if it has one, must have passed. The skill also notes how to extend validation: adding a new check kind means adding a branch to the validation step, and nothing upstream changes.